`@terminal:` adds terminal output to a prompt in the Claude Code VS Code extension. In the prompt box, type it followed by the terminal's title. If the title contains spaces, write underscores in their place. A terminal titled "dev server", for instance, is written like this:

```
@terminal:dev_server
```